Task augmentation, in Model Context Protocol (MCP) proposal SEP-1686 (created 2025-10-20), means adding task metadata to a request's `_meta` so that its status and result can be fetched later. Support on the receiving side is optional. A receiver, the client or server handling the request, that does not support augmentation on that request MUST process it normally and ignore any task metadata in `_meta`. One that does support it MAY choose which request types allow tasks. SEP-1686 records the experimental tasks feature of the `2025-11-25` specification and is preserved as history.